After Inference hooks are re-allowed in a Claude Enterprise organization, the AI security server still receives nothing, because **Enforce verdicts** has been forced off and must be enabled again. Any tripped circuit breaker is cleared at that point, and the saved endpoint configuration, custom headers and signing secret are still there, as with a simple enforcement pause. During the off period, all checks were halted and the settings could not be reached. This cycle is governed by **Allow for your organization** under **Data and privacy**.